The Bota plugin for Claude, which lets users search, read and play back their Bota recordings and transcripts, provides five tools. Its Claude marketplace listing names them as `fetch`, `list_recordings`, `search`, `get_recording_media` and `get_recording_audio`.